**Paying for one request to learn why credit fails**

Logs don't always explain why a refusal's credit token isn't being redeemed. In that situation, a developer using the fallback credit beta on Claude Platform can run a test request whose response contains a `reason` field, and read the cause there. The cost to plan for is the request itself, which is billed. To get this behavior, send the token with `mode: "best_effort"`.